Field engineers at Tomasz's energy company spend their days away from a desk and want the assistant's app on their phones. The office teams don't need it there. Tomasz, an Owner of the company's Claude Enterprise organization, wonders whether one rule has to cover everybody.

It doesn't have to. On Claude Enterprise plans, the mobile app restriction, which controls whether members reach their organization from the Claude mobile apps, can also be set for each custom role. The restriction's options are No restriction, Block unmanaged apps, and Block all mobile apps.

If the engineers and the office staff hold different custom roles, Tomasz can set the restriction for each of those roles. Owners on both Team and Enterprise plans have the organization's Mobile app restriction setting, while setting it per custom role is an Enterprise capability.